**Q: We verified `example.gov` in Claude for Government, so our field staff at `sub.example.gov` are covered too, correct?**

They aren't. Claude for Government treats a subdomain as a separate domain, so verifying `example.gov` does not extend to email addresses ending in `sub.example.gov`. Since users are routed to a tenant by the domain of their email address, the subdomain needs its own verification. A tenant can hold more than one domain, so a tenant administrator can add it on the Identity and access page: enter `sub.example.gov` in **Claim a domain**, click **Claim**, publish the DNS TXT record shown, and click **Verify now** once the record is live.